`model` on a hillclimb/v2 `Variant` has the type `string | string[]` and is optional. A `Variant` is one compared version in the eval's `state.json`, and this field records the distinct `row.model` values found among that version's rows. One distinct value produces no special marker. More than one makes the report show a "mixed" chip.

```ts
model?: string | string[]   // "mixed" chip if more than one value
```